A harness, as defined in Anthropic's July 22, 2026 article "How Outtake built a cyber investigator on Claude," is a supportive environment of memory, tools, skills, and guardrails for an AI agent. The article says harnesses are now replacing elaborate workflows. In the early days of agents, builders scripted behavior in advance with hardcoded, deterministic, step-by-step paths, in order to keep the agent from going off the rails.